**Questions and answers for teams still on older Fable and Mythos models**

*Our code calls Claude Mythos 5 and never checks for refusals. Does that survive an upgrade?*
No. Claude Mythos 5, which succeeded the invitation-only `claude-mythos-preview`, had no safety classifiers, so `stop_reason: "refusal"` could not occur. Claude Mythos 5.1 applies safeguards that vary with the access program, and calling code has to handle that stop reason.

*What would we gain from the 5.1 generation?*
Claude Fable 5.1, and therefore Claude Mythos 5.1 as the same model, brought per-message `effort`, `clear_at` system messages scoped to a turn, `thinking.display: "updates"` for progress updates, and content provenance. Compared with Claude Fable 5, Claude Fable 5.1 does better at computer use, vision, multistep research, long-context retrieval, long-running agentic coding, and work on documents, spreadsheets and slides.

*Is Claude Mythos 5.1 interchangeable with Claude Fable 5.1?*
Nearly. For `claude-mythos-5-1`, the API enforces by default its check on edited earlier turns on the Claude API, Vertex and Foundry. Only verified organizations can use it.

*We deploy on Claude Platform on AWS. Can we use Mythos there?*
Claude Mythos 5.1 is not offered on that platform, and the docs do not list Claude Mythos 5.2 for it either. Claude Mythos 5.2 runs on the Claude API and Claude Models on Google Cloud (Anthropic managed).

*Will moving to Claude Mythos 5.2 give us a fresh rate limit?*
It will not, because it shares one combined limit with Claude Mythos 5.1 and Claude Mythos 5.

*Which model suits a new project?*
Most workloads should start on Claude Opus 5.6. If evals at higher effort still fall short, use `claude-fable-5-2`, or `claude-mythos-5-2` where the organization has access.